A museum's visitor app lets people choose among several Claude models. The developer is adding a button for asking about a photo of an exhibit and must decide which models can show it.

Vision, the stable Claude feature for analyzing images sent as `image` content blocks, is supported on these model IDs:

- Fable: `claude-fable-5-2`, `claude-fable-5-1`, `claude-fable-5`
- Mythos: `claude-mythos-5-2`, `claude-mythos-5-1`, `claude-mythos-5`, `claude-mythos-preview`
- Opus: `claude-opus-5-6`, `claude-opus-5-5`, `claude-opus-5`, `claude-opus-4-8`, `claude-opus-4-7`, `claude-opus-4-6`, `claude-opus-4-5-20251101`
- Sonnet: `claude-sonnet-5-6`, `claude-sonnet-5-5`, `claude-sonnet-5`, `claude-sonnet-4-6`
- Haiku: `claude-haiku-5-5`, `claude-haiku-4-5-20251001`

The app can enable the photo button whenever the selected model is one of these twenty. Two of the IDs carry a date suffix, which belongs in the app's list exactly as written: `claude-opus-4-5-20251101` and `claude-haiku-4-5-20251001`.